**`ReActAgent` writes its own sub-questions**

A LlamaIndex `ReActAgent` can split a comparison into separate questions, one per tool. In the Claude Cookbook ReAct agent tutorial (March 2, 2024, Python), the agent, configured with Claude Opus 5.5, was asked to compare and contrast Uber's and Lyft's 2021 revenue growth. It did not forward that request verbatim. Each company's 10-K query engine, a retrieval tool over that filing, received a narrower question written by the agent:

```
Action: lyft_10k
Action Input: {"input": "What was Lyft's revenue growth in dollars and percentage in 2021 compared to 2020?"}

Action: uber_10k
Action Input: {"input": "What was Uber's revenue growth in dollars and percentage in 2021 compared to 2020?"}
```